During a review call, product manager Odile wants to show her team how their reading app reflows as the folding phone opens, moving the hinge by hand while she talks instead of typing requests to Claude.

The iOS Simulator pane in Claude Code Desktop (public beta on macOS) has manual fold controls for an iPhone Duo simulator. Three pose buttons sit next to the rotate button, and holding the pointer over one reveals its name: **Closed**, **Half open**, or **Open**. Clicking a button folds the simulated device into that pose.

When a teammate asks about an angle somewhere in between, Odile moves the pointer over the pose buttons. A slider appears above them, and dragging it sets the angle. Her Mac needs Claude Desktop v4.29.0 or later and Xcode 27.1 or later with its iOS simulator runtime.